The head of support at a software firm wants her agents to type questions into Zoom and get answers written by an AI. She asks her developer where the AI fits into the flow.

It sits in the third of four steps. The Zoom Team Chat skill (`build-zoom-team-chat-app`), included in the partner-built Zoom plugin in anthropics/knowledge-work-plugins, describes the LLM (large language model) integration pattern as User Input → Chatbot receives → Call LLM → Send response. An agent types a question, the chatbot receives it, the chatbot's code calls the model, and the reply is sent back. The chatbot therefore stands between the user and the model.

For implementation, the developer can open `examples/llm-integration.md`, which covers Claude/GPT, or the Claude Chatbot sample at https://github.com/zoom/zoom-chatbot-claude-sample. The skill lists message length as limited to 4,096 characters, so each reply has to fit within that.